A founder rebuilding her scheduling app in a new language is also reorganizing it from top to bottom. She has heard of translating a few files two ways and comparing them, but her new files won't line up with the old ones.

Anthropic's July 16, 2026 article on code migrations with Claude Code says that this step 2 stress test works only for structure-preserving migrations, where two translations of the same file are comparable line by line. When the rulebook is a redesign, as in Mike Krieger's Python-to-TypeScript port, the equivalent test is to attack the design document directly with adversarial reviewers and then validate it with a disposable end-to-end run.

In either case, any translated files get thrown out. The goal of the step is to refine the rules, not to make incremental progress.